# Worked Example: Checking an Older Video SDK Sample Against the Zoom Plugin's Variable Names

Suppose a developer starts an Android app from an older Zoom Video SDK sample whose `.env` file contains these lines:

```bash
ZOOM_SDK_KEY="your_key"
ZOOM_SDK_SECRET="your_secret"
```

The developer checks the file against the Video SDK environment variable reference in the Zoom plugin, a Claude plugin found in Anthropic's knowledge-work-plugins repository.

**Names.** The reference notes that some older samples use `ZOOM_SDK_KEY` and `ZOOM_SDK_SECRET`, and it says to prefer the explicit `ZOOM_VIDEO_SDK_*` names. The developer therefore renames the two entries:

```bash
ZOOM_VIDEO_SDK_KEY="your_key"
ZOOM_VIDEO_SDK_SECRET="your_secret"
```

The secret is marked server only, so that second line belongs in the backend's configuration and not in the Android client's.

**A missing base URL.** The sample has no `VIDEO_SDK_BASE_URL`. That is acceptable, because the variable is optional. If the developer adds it, it holds the base URL for the app backend and is set to the deployed environment.

**No session or user name.** `VIDEO_SDK_SESSION_NAME` and `VIDEO_SDK_USER_NAME` are absent too. Both are runtime values. The app's workflow creates the first, which identifies the session or topic, and the app's user profile or context provides the second, which is the display name in the session.

**Platform.** Since the client is an Android app, the developer turns last to the Android variant. The reference points to platform-specific environment variable variants for four platforms: Android, iOS, macOS and Unity.